**Q: Three different teams own our cloud, our directory and our Anthropic account. Who has to be involved to federate Azure with the Claude API?**

Probably all three, because Workload Identity Federation with Microsoft Entra ID needs permissions in three places:

- **Azure subscription:** permission to assign managed identities, or to configure Entra Workload Identity if you run on Azure Kubernetes Service (AKS).
- **Microsoft Entra tenant:** permission to create one app registration and its service principal. These represent the shared Claude API audience, and no token request succeeds until they exist.
- **Claude Console:** permission to create service accounts, federation issuers and federation rules for your Anthropic organization.

Ask the directory team for the Entra tenant ID while you're at it, since that is a prerequisite too.